**Pointing Claude Code at an AWS SSO profile**

Once you have an SSO profile for IAM Identity Center, two actions make it usable for Claude Code on Amazon Bedrock. First you authenticate in the browser to receive temporary credentials, and then you tell the shell which profile applies. The sign-in command is identical in every shell, while the variable syntax differs: Bash and Zsh use `export AWS_PROFILE=your-profile-name`, and PowerShell uses the form below. Swap in the real profile name before running it.

```powershell
aws sso login --profile=your-profile-name

$env:AWS_PROFILE = "your-profile-name"
```